**Submitting many requests together, and stopping a bad run**

A data analyst at a retailer sends product reviews to Claude one by one in a loop. He wants to submit them as a group, check on the job, and stop it if he spots a mistake in his prompt.

A message batch is such a group of requests. In the beta namespace of the Anthropic Python SDK, `client.beta.messages.batches` handles it:

- `create(**params)`: POST /v1/messages/batches
- `retrieve(message_batch_id)`: GET /v1/messages/batches/{message_batch_id}
- `cancel(message_batch_id)`: POST /v1/messages/batches/{message_batch_id}/cancel
- `list(**params)`: GET /v1/messages/batches
- `delete(message_batch_id)`: DELETE /v1/messages/batches/{message_batch_id}

Creating, retrieving and canceling each return a `BetaMessageBatch`. Listing returns the paginated `SyncPage[BetaMessageBatch]`, and deleting returns `BetaDeletedMessageBatch`.

```python
# client is the SDK client; params holds the request's keyword arguments
batch = client.beta.messages.batches.create(**params)
batch = client.beta.messages.batches.retrieve(message_batch_id)
batch = client.beta.messages.batches.cancel(message_batch_id)
```

Cancel and delete are separate operations with different verbs and return types.